**Any setup needed before a Claude agent writes code on a project spanning many sessions?**

Yes. The multisession software development pattern for Claude's memory tool devotes the first session to setup. This initializer session creates the memory files before any substantive work starts:

1. A progress log that tracks what has been done and what comes next.
2. A feature checklist that defines the scope of work.
3. A reference to any startup or initialization script the project needs.

The pattern is meant for software projects that span multiple agent sessions. Its point is to structure memory deliberately at the outset rather than letting notes accumulate ad hoc during the work, so each later session can resume from the state the previous one recorded.